The team behind a language-tutoring app saves each chat as its own `Message` objects in a database, then rebuilds the request from those objects when a student returns. Nothing looks different on screen, yet a comparison of two requests shows tiny changes scattered across many messages of different types.

The round trip is lossy. Passing history through `from_dict` and `to_dict`, re-encoding it as JSON, or calling `.strip()` on content can alter interior whitespace, number formatting, keys or text. On the Claude API, preserved thinking requires the conversation before a replayed `thinking` block to be unchanged, so these small differences fail the check with pattern `reserialized` and kind `blocks_modified`.

Persist the wire JSON, meaning the messages as they actually traveled to and from the API, and replay that. Messages for a request should never be rebuilt from the app's domain objects.